# Reference: security controls after Claude Desktop moves to Claude Enterprise

While someone works in Claude Enterprise, most of the settings an organization deployed for Claude Desktop on a cloud provider no longer apply to them. That includes permission, plugin, and browser limits. Claude gives no warning, even when the keys remain deployed, so replacements belong in place before the migration.

| Control | In Claude Enterprise |
|---|---|
| Telemetry and network egress of tasks | Organization settings |
| Code sessions' telemetry | Claude Code's managed settings |
| SSH host limits for Code sessions | Claude Code's managed settings; any host is allowed until a list is set |
| Code session retention | `cleanupPeriodDays` in Claude Code's managed settings |
| Remote managed MCP servers | Add them as connectors |
| Microsoft 365 connector | Keeps working |
| Telemetry opt-outs | No replacement |
| Egress list for Code sessions | No replacement |
| Locally run managed MCP servers | No replacement |
| Retention of tasks | No replacement, unless the HIPAA configuration is applied |

In an organization with the HIPAA configuration applied, `cleanupPeriodDays` extends to tasks as well, including chats that migrated.

Two further points concern what users bring along. Plugins that migrate are not scanned, and both skills and plugins keep their earlier on or off state together with their hooks and tool permissions. The command sandbox in Code sessions remains on only where `allowedWorkspaceFolders`, the key listing permitted folders, is set in the policy or profile itself.